Claude Managed Agents does not currently offer the computer use tool. That tool is the Anthropic-defined client toolset, `computer_toolset_20260801`, through which Claude takes screenshots and operates a mouse and keyboard. To use it, a developer adds `{"type": "computer_toolset_20260801"}` to the `tools` array of a Messages API request, and the developer's own application runs each call in an environment that the developer controls.